**Q: We're still on Opus 4.5 and Sonnet 4.6 for a few services. Do we have to upgrade to a 5-series model before using Claude's code execution tool?**

No upgrade is needed, as both are supported. Across the Opus, Sonnet and Haiku families, the code execution tool works with:

- **Opus:** `claude-opus-5-6`, `claude-opus-5-5`, `claude-opus-5`, `claude-opus-4-8`, `claude-opus-4-7`, `claude-opus-4-6`, `claude-opus-4-5-20251101`
- **Sonnet:** `claude-sonnet-5-6`, `claude-sonnet-5-5`, `claude-sonnet-5`, `claude-sonnet-4-6`
- **Haiku:** `claude-haiku-5-5`, `claude-haiku-4-5-20251001`

Each of these accepts all three current tool versions: `code_execution_20250825`, `code_execution_20260120` and `code_execution_20260521`. Claude Haiku 4.5 carries a caveat: programmatic tool calling and REPL state persistence aren't available on it, so the two newer versions behave like `code_execution_20250825`.